Administrators who want ADMX or Profile Manifest policy templates for Claude Desktop's settings can get them from the app itself. The export can include the settings for third-party inference, those for standard Claude Desktop, or both. This ability arrived in v5.11492.0 (2026-11-12), and the command is found under Developer as Export Configuration Template.